The Unreal Architecture page in the partner-built Zoom plugin for Claude states one key concept for Zoom Meeting SDK work in Unreal: always separate wrapper behavior from core SDK behavior. Wrapper behavior is Unreal-specific and belongs to the Unreal wrapper layer, which adapts methods for Blueprint/C++. Core SDK behavior follows native reference semantics and belongs to the core Meeting SDK layer, the native behavior baseline. The page is part of the plugin's Meeting SDK skill in the anthropics/knowledge-work-plugins GitHub repository.